**Q: A coworker sent me a blob of JSON describing an MCP server. Is there a way to hand that straight to Claude Code instead of translating it into flags?**

Yes, `claude mcp add-json` takes a server name and the JSON configuration directly. The syntax is `claude mcp add-json <name> '<json>'`. This example adds an HTTP server with an authorization header and then checks the result:

```bash
claude mcp add-json weather-api '{"type":"http","url":"https://api.weather.com/mcp","headers":{"Authorization":"Bearer token"}}'
claude mcp get weather-api
```

Two conditions apply. The JSON must conform to the MCP server configuration schema, and it must be properly escaped in your shell. Running `claude mcp get` with the name you chose verifies that Claude Code added the server.